Three sessions can meet the same Claude Managed Agents (beta) agent update differently. One that was running before the update continues on its pinned version. One started afterwards with no explicit version gets the latest. One started afterwards with `{type: "agent", id, version}` gets exactly the version named. The behavior behind all three cases is that an update which changes the agent bumps its version.